**Enter and new lines in a multi-line `Input` of a Claude Code mod**

A multi-line `Input` is a Claude Code mod's text field with `rows` set to 2 or more, which requires Claude Code v2.1.301 or later. In the terminal, Enter still submits such a field. To start a new line, the user types a backslash and then presses Enter, or presses Shift+Enter where the terminal emulator supports it. These are the same keys as in the Claude Code prompt.

```javascript
Input({ key: 'note', label: 'Note', placeholder: 'Write a note', rows: 4, onSubmit: () => {} })
```